**Specific prompt wording that raises Claude's design quality?**

I've built several pages with Claude and want phrases that work better than "make it nicer."

**Answer:** Three techniques are worth trying. One is to reference a quality benchmark, giving Claude a standard to aim at, such as "top-tier consulting report" or "premium SaaS product." Another is to frame Claude as a domain expert with wording like "approach this as a senior designer would." The third is to ask Claude to grade its own output against high quality standards and then refine it. These help because Claude can sometimes settle on functional choices, like standard fonts and default colors, and different prompting gets more varied results.